**Q: People mention saving workflows as skills, but my Claude in Chrome still has the classic side panel. What's my option for reusing a prompt?**

With the classic side panel of Claude in Chrome, you can save the workflow as a shortcut instead of a skill. Find the previous prompt you want to reuse, such as one asking Claude to compare laptop specs across your open tabs, and click the shortcut icon below it. This route applies to users who still have the classic side panel. Otherwise, the way to keep a repeated workflow is to ask Claude to save it as a skill, then type "/" and select it later.